**Review comments on a team-chat bot**

This Python bot sends Claude API requests to Claude Haiku 5.5. That model has preserved thinking, so a `thinking` block's `signature` records the conversation that produced it and is checked on replay. `send` and `BadRequest` are the bot's own helpers.

```python
def handle(event):
    history = sessions[event.channel_id]
    system = f"{BASE}\nSpeaking with: {event.user}\nTurn: {len(history)}"
    history.append({"role": "user", "content": event.text})
    try:
        return send(system, history)
    except BadRequest:
        return send(system, strip_thinking(history))
```

**Session key.** Each user is meant to have a separate conversation, yet the key is the channel. Shared keys and multiplexed users are the typical ways that a block from one conversation gets replayed under another. Please key the history by conversation.

**System prompt.** The user line and the turn counter are computed per request, so `system` changes between turns. Check `BASE` too, along with the first user message, for a date or time, working directory, git status, feature flags, model or client version strings, a token counter, or memory and instruction files re-read from disk.

**Retry.** The handler answers a 400 by stripping the thinking blocks and keeps no record that it did so. This is one of four handling patterns that a preserved thinking audit looks for. The other three need a look at `strip_thinking` and the session store:

- filtering out `thinking` or `redacted_thinking` blocks;
- reordering them;
- storing their text truncated or re-wrapped, since a modified thinking block produces a 400 of its own.

The first two comments matter beyond a single turn. A stale block fails again on every later request that replays it.